**Filling in the blanks on a company**

Darnell recruits engineers for client firms. He has the names of several businesses that visited his agency's site, plus one bare IP address, and he needs fuller details and people to approach.

Adding such information is called enrichment, and the Leadfeeder connector for Claude has five tools for it. Two jobs come in pairs, each with a tool to estimate and a tool to create. For companies these are `estimate_company_enrichment_job` and `create_company_enrichment_job`. For finding contact data they are `estimate_find_contact_data_job` and `create_find_contact_data_job`. The fifth, `enrich_ip`, is the one named for IP addresses. Leadfeeder's listing says that a user can ask Claude in plain language to enrich companies with the right contacts, and Leadfeeder says the contact data comes from its B2B database, built from publicly available sources.